Stargazers ask a telescope-session planner what is visible right now, so its developer stamps the current time into the system prompt on every turn. On Claude Fable 5.2, follow-up requests start failing with a 400.

The app returns preserved thinking blocks, meaning the model's earlier reasoning, with each request. The Claude API's history-editing check compares the conversation with its state when each block was produced. A different system prompt, a different tool list or an altered earlier message can each cause the rejection, and Claude Fable 5.2 applies the check to every account. A fresh timestamp makes the system prompt differ on every call.

The durable fix is a harness (the code that assembles requests) that never edits history. Here that means keeping the system prompt, tools and past messages fixed, and putting the current time in the newest user message.